**I got my first Claude Code prompt hook working with just `type` and `prompt`. What other settings can I tweak, and what happens if I leave them alone?**

A prompt hook, which asks an LLM for a decision, accepts three optional fields:

- `model` picks the model that does the evaluation. Without it, the hook uses the model Claude Code uses for background functionality.
- `timeout` is measured in seconds, with a default of 30.
- `continueOnBlock` defaults to `false`. When it is `true` and the evaluating model answers `ok: false`, the reason goes back to Claude and the turn continues instead of ending.

`continueOnBlock` only matters on the events it applies to. `PreToolUse` and `PostToolUse` honor it, for example, whereas `PostToolUseFailure` and `TaskCreated` continue the turn whatever you set.